**Briefing for an Android team adopting the Zoom Contact Center SDK**

*Where this guidance comes from.* The anthropics/knowledge-work-plugins repository holds a partner-built Zoom plugin for Claude. Within its contact-center skill, a samples validation summary reports checks of lifecycle and architecture against five references. One is the Android package, `android-zccsdk-5.2.0.zip`. The others are the iOS package, `ios-zccsdk-5.2.0.zip`, and three web samples on GitHub:

- https://github.com/zoom/ZCC-Zoom-App-Advanced-Sample
- https://github.com/zoom/zcc-javascript-quickstart
- https://github.com/zoom/zcc-nextjs-sample

*What it confirms for Android.* The native Android pattern has four parts. Initialization takes place in `Application.onCreate`. The service's `init` is called with a `ZoomCCItem`. The channel is presented with `fetchUI`. On cleanup the app calls both `logoff` and `releaseZoomCCService`. A code review can use these names as a checklist, including a check that neither of the two cleanup calls is missing.

*What to be careful with when gathering material.* The summary lists several contradictions and drift signals, its term for places where material disagrees or has fallen out of step. Two of them concern the reliability of things a team might copy from.

Scraped reference pages are one. They contain parser artifacts, specifically `TODO` and error pages, and the summary says they should not be taken as canonical API surfaces.

Public sample manifests are the other. Some of them hold values that conflict with the expected configuration for embedding Contact Center. The summary does not say that every manifest has this problem, and its instruction is to review such manifests per environment.